Some administrators want Claude Code to quit rather than run when it can't retrieve current policy. For sessions that fetch server-managed settings, this fail-closed behavior means pausing at startup until a new fetch completes and exiting when the fetch doesn't succeed. Setting `forceRemoteSettingsRefresh` to `true` in managed settings turns it on; the key does nothing in a developer's user or project settings.